`/loop` is a Claude Code command for in-session scheduling: it schedules local tasks within an open CLI session. The work runs on your own machine. That sets it apart from cloud scheduled tasks, formerly called routines, which execute on Anthropic-managed cloud infrastructure, or on an organization's self-hosted environment when routed there. Cloud scheduled tasks in Claude Code are in research preview and are created from the CLI with a different command, `/schedule`.